**Q: A teammate told me the Zoom Contact Center SDK for Android handles campaigns as well as the regular channels. Is she right, and how does it do that?**

She is right. According to the `contact-center/android` skill in the partner-built Zoom plugin (anthropics/knowledge-work-plugins), the Zoom Contact Center SDK for Android provides campaign support through two things: a web campaign service and campaign metadata. The skill lists this separately from the four channel services for chat, video, ZVA and scheduled callback, and it names campaign mode among the cases that it is meant to help with.

One related rule concerns identifiers. Campaign mode uses `apiKey`, as scheduled callback does, whereas chat, video and ZVA use `entryId`.